A developer building a museum audio-guide script writer asks a coding agent to set up his local agent server and send it a test message. The coding agent runs commands one at a time and has no live terminal in which to type back and forth.

On self-hosted Claude Managed Agents, the `ant` CLI command `ant beta:sessions connect` chats with a session, and it needs an interactive terminal. Without one, two commands split the job. `ant beta:sessions:events send` sends the message to the session, and `ant beta:sessions:events list` reads the reply.

His coding agent uses that pair, with `ANTHROPIC_BASE_URL` and `ANTHROPIC_API_KEY` set so that `ant` reaches the self-hosted server. At his own keyboard, the developer can still use `ant beta:sessions connect`.